**Decision guide: Amazon S3 or Google Cloud Storage for Claude API External Storage**

The beta Create External Storage endpoint of the Claude API (header `anthropic-beta: efs-2026-10-01`) registers one bucket from an organization's own cloud account. Its required `provider_config` parameter describes either an Amazon S3 bucket or a Google Cloud Storage bucket, and the `type` field says which. The optional `display_name` and `user_profile_id` parameters sit beside `provider_config` for both providers.

| | Amazon S3 | Google Cloud Storage |
|---|---|---|
| `type` | `"aws"` | `"gcp"` |
| Owner field | `account_id` | `project_number` |
| Owner value | 12-digit ID of the AWS account that owns the bucket | Number, not ID, of the project that holds the bucket |
| Other fields | `bucket_name`, `region` | `bucket_name`, `region` |

**If the bucket is on S3,** give its AWS region in `region`. Registered storage is verified at activation, and activation fails if Anthropic can't use buckets in that region.

**If the bucket is on Google Cloud,** check its location type first. Only the single regions that the setup guide lists are accepted, and `us-east5` is one example. A dual-region or multi-region bucket isn't supported, so a team whose only candidate is such a bucket needs one in a listed single region.

**If the request goes through Claude Platform on AWS,** expect a different identifier for S3 storage. An External Storage `id` normally starts with `estrg_`. Through Claude Platform on AWS, storage whose `provider_config.type` is `aws` uses its bucket ARN as the ID, in the form `arn:<partition>:s3:::<bucket_name>`, where `<partition>` is the partition of the bucket's region.